**Workflows and References Compared in the Zoom Plugin's `start` Skill**

The `start` skill belongs to the partner-built Zoom plugin for Claude in the GitHub repository anthropics/knowledge-work-plugins. It is meant for users who need to choose the right Zoom surface, shape an architecture, or reach the correct implementation skill without reading the whole Zoom doc set first. It points to two kinds of material, and they come into play at different times.

**Workflows are selected first.** They are the skills named in the routing table, each tied to a user goal. Choosing the right Zoom surface for a new project leads to `plan-zoom-product`. Setting up OAuth, tokens, scopes or app credentials leads to `setup-zoom-oauth`. Using Zoom-hosted MCP for AI workflows leads to `setup-zoom-mcp`, and debugging a broken integration leads to `debug-zoom`.

**Supporting references come second.** The skill lists eight under the instruction "Use these only after selecting the workflow":

- `general`
- `rest-api`
- `meeting-sdk`
- `video-sdk`
- `webhooks`
- `websockets`
- `oauth`
- `zoom-mcp`

Some names in the two groups look alike and are easy to mix up:

| Topic | Workflow to route to | Supporting reference |
|---|---|---|
| OAuth | `setup-zoom-oauth` | `oauth` |
| MCP | `setup-zoom-mcp` | `zoom-mcp` |

A user asking about tokens and scopes is routed to `setup-zoom-oauth`, not to `oauth`. The latter is a reference, and like the other seven it is reserved for use after the workflow has been picked. The same order holds for `setup-zoom-mcp` and `zoom-mcp`.